**When did the Salesforce integration for Claude come out, and is it a finished release?**

Anthropic announced Salesforce in Claude in the Claude changelog on September 15, 2026, and the announcement described it as available in beta. The changelog entry is labeled "Beta" and is titled "Salesforce in Claude is now available in beta," so what was announced on that date was a beta release. Salesforce in Claude is a plugin, built with Salesforce, that brings a seller's accounts, opportunities, and pipeline into Claude. Anthropic filed the entry under the Claude product, the Plugins feature, and the Sales department.